**Once a Claude Managed Agents session exists, is its GitHub setup completely frozen? That's what I've been telling my team.**

Not completely. Two operations remain open on a running session in Claude Managed Agents (beta, header `managed-agents-2026-04-01`). You can list the session's repository resources, meaning the GitHub repositories mounted in its sandbox, and you can rotate the authorization token of each one. In the Python SDK, those calls are `client.beta.sessions.resources.list()` and `client.beta.sessions.resources.update()`. The update identifies the repository by its resource `id`, which the list call returns.

Your team is right about one part: the set of mounted repositories is fixed. They are attached for as long as the session lasts, so mounting different ones takes a new session.